The model picker in Claude Desktop on Claude for Government does two jobs. It shows which Claude model is answering you, and it lets you switch to a different one. Its entries are not the same for everyone, because the list depends on the seat tier that your organization has assigned to you.